**Q: How were the Binder Gauntlet developability descriptors calculated? Tool and settings, please.**

A: The Binder Gauntlet back-tests computed them with Biopython. Each descriptor comes from the protein's sequence and, where a structure exists, from that structure. Surface accessibility was calculated with the Shrake–Rupley method, using a 1.4 Å probe and counting protein heavy atoms only. These settings underlie the structure-based columns for the public reference panel in `binder-gauntlet/backtests.md`, such as the hydrophobic share of the surface and the area buried in an interface. Of the 24 reference proteins, 18 have a structure, so the remaining ones contribute sequence descriptors only. All of the values are computed, and none is a laboratory measurement.